The skills list on Claude Team and Enterprise plans has three sections. Personal skills holds skills you created or uploaded yourself. Shared with you holds skills from colleagues, which stay off until you turn them on, although on Enterprise plans some arrive already turned on. Organization skills holds skills published to your organization and skills your owner has provisioned; you install these from the directory rather than enabling them from the list.